The CLAUDE.md Update Guidelines, a reference file of the claude-md-improver skill in Anthropic's claude-md-management plugin, open with one core principle for editing a project's CLAUDE.md file. In its own words: "Only add information that will genuinely help future Claude sessions. The context window is precious - every line must earn its place." A proposed line therefore qualifies only if later Claude sessions working on that project would benefit from having it.